Midway through a contest, a hackathon emcee notices that the leaderboard on the projector has stopped moving. In Agent Battle, the Claude Managed Agents Minecraft workshop in Anthropic's anthropics/cwc-workshops repository, that page is the cast view, and the runbook `HOST.md` says to refresh the browser tab first. If it still fails, he checks `EVENT_URL/api/config`, where `EVENT_URL` is the event server's address.

When that endpoint doesn't respond, he restarts the service from the hosting dashboard. On Fly, that means the web UI button or this command:

```bash
fly apps restart <app>
```

According to the runbook, participants' bots reconnect within seconds of the restart. Scores are not lost, because the server keeps a snapshot on disk or on a volume.